Oldest first or newest first are the two orderings that the beta Compliance API on the Claude platform defines for its Review endpoints. Newest-first ordering is written `"desc"`, while oldest-first ordering is written `"asc"`. The sort-direction type that holds one of these two strings is named `BetaComplianceReviewOrder`.

```
"desc"   newest first
"asc"    oldest first
```